**Q: When a long conversation gets summarized, I want a copy of the full thing first, and I'd also like to see the summary afterward. I'm using Python. What do I hook into?**

Python covers the first half. The Claude Agent SDK calls this summarizing step compaction, and it has a hook event on each side of it.

`PreCompact` fires on a conversation compaction request. It is available in both Python and TypeScript, and archiving the full transcript before summarizing is a typical use, so register your callback there.

`PostCompact` fires when compaction completes, and it's where you would log the generated summary. That event is TypeScript-only, so the Python Agent SDK doesn't have it. An agent written with the TypeScript SDK can register both.